Running and canceling an automation workflow are the actions named by `run_workflow` and `cancel_workflow`, two tools of the CodeWords plugin for Claude. A workflow's requests, logs, and output appear in three further tool names: `get_workflow_requests`, `get_workflow_logs`, and `get_workflow_output`. Together these make up the five workflow tools shown on the Claude marketplace listing for CodeWords.